Translators are waiting on a town recycling helper's string file, and the developer must hand over a message for every way an online lookup can go wrong. Guessing from logs has produced only two cases.

Claude's web search tool has six possible error codes. On the Messages API, each arrives as the `error_code` of a `web_search_tool_result_error` object inside a 200 response. A Python dictionary can hold the complete set with its meanings:

```python
SEARCH_ERRORS = {
    "too_many_requests": "Rate limit exceeded",
    "invalid_tool_input": "Invalid search query parameter",
    "max_uses_exceeded": "Maximum web search tool uses exceeded",
    "query_too_long": "Query exceeds maximum length",
    "request_too_large": "Search request too large",
    "unavailable": "Internal error",
}
```

So `too_many_requests` is the rate limit case, `invalid_tool_input` points to a bad search query parameter, and `unavailable` reports an internal error. "Nothing found" needs a separate string, because a search without matches returns an empty `content` list and no code.